Telling a user "you unlinked this app" after a failed refresh can be wrong. With Sign in with Claude, currently in beta, the refresh token may simply have expired, or a later sign-in with offline access may have replaced it while the user's sign-in connection (the lasting link between the app and their Claude account) kept its ID. These cases and a real unlink all return one error code, `invalid_grant`. The app can say that the user is signed out, then send them to sign in again with offline access.